Five sticky notes sit on the desk of a shipbuilder's internal tools developer: stop classified material from reaching Claude, check labels on uploads, keep transcripts, measure usage, and apply house rules. She has been scoping five separate projects.

All five are use cases for Inference hooks, a Claude Enterprise feature. Anthropic sends governed prompts to an AI security server, an HTTPS service run by the organization or its security vendor, and waits for an allow or deny verdict.

- Data loss prevention (DLP), the most common deployment, forwards transcripts to a DLP scanner.
- Sensitivity label checks allow or deny an uploaded file by its Microsoft Purview sensitivity labels, using file checks, which are in beta and don't cover every upload.
- Real-time transcript archival stores each transcript and always allows.
- Prompt telemetry measures use as it happens.
- Policy engines enforce the organization's own rules before inference.